Claude Haiku 5.5 as a coding subagent should be compared with lower effort before it is adopted. On an internal Anthropic coding benchmark run on Claude Managed Agents, Claude Opus 5.5 at `medium` received Haiku 5.5 subagents and a short delegation prompt. Cost per attempt dropped 32%, and the pass rate dropped about 4 percentage points (95% interval 1.3 to 7.1). A mix of `low` and `medium` effort with no subagents would give about the same result at that cost, so the subagents were an alternative to lowering effort, not an improvement on it.